**How the Java chatbot gets its `McpClient` instances from configuration**

One or more `McpClient` objects are created for the Java Spring AI chatbot from settings alone. The example asks for an enabled Model Context Protocol (MCP) client of type `SYNC`, named `brave-search-client` at version `1.0.0`, with a `20s` request timeout and tool callbacks on. It points to `classpath:/mcp-servers-config.json` for the stdio server definitions and reads the Anthropic key from `${ANTHROPIC_API_KEY}`. These values in `application.yml` activate `spring-ai-starter-mcp-client`.

```yml
spring:
  ai:
    mcp:
      client:
        enabled: true
        name: brave-search-client
        version: 1.0.0
        type: SYNC
        request-timeout: 20s
        stdio:
          servers-configuration: classpath:/mcp-servers-config.json
        toolcallback:
          enabled: true
    anthropic:
      api-key: ${ANTHROPIC_API_KEY}
```